**Q: When I use Claude for Google Workspace, will I be copying text back and forth between my doc and a Claude tab? That's what I do now and it gets old.**

No, the copying goes away. The Claude for Google Workspace add-on, announced in public beta on October 6, 2026, opens Claude in a sidebar beside your file, so there's no switching between apps or browser tabs. From that sidebar, Claude can read the Google doc, sheet, or deck you have open. It also sees your current selection, whether that's text, cells, or slides, and it can make its changes directly in the file.